A developer building a meeting-notes tool on Microsoft Foundry hard-codes `claude-sonnet-5-6` in requests. A colleague created the deployment under a custom name, `notes-prod`, and the developer is unsure which string the code should send.

On Microsoft Foundry, the deployment name is what a request sends. For this project that is `notes-prod`.

The two strings often look interchangeable because Foundry deployments default to the Claude API model ID, or to the alias where one exists. A Claude Sonnet 5.6 deployment left at its default is named `claude-sonnet-5-6`, and sending that string is then correct. An alias, for models before the 4.6 generation, is a convenience pointer that resolves to a dated ID.

For upgrade planning, Foundry follows the Claude API lifecycle schedule. Claude Sonnet 5.6 retires there not sooner than December 21, 2027.